**Smallest possible body for `client.beta.environments.create` in Claude Managed Agents? Python SDK.**

Only `name` is marked required, and `description` is an optional string. An environment also has a `config` object for hosting type, networking and packages, plus a `metadata` object of key-value pairs. The full shape is:

```json
{
  "name": "string (required)",
  "description": "string (optional)",
  "config": {
    "type": "cloud | self_hosted",
    "networking": { "type": "unrestricted | limited" },
    "packages": { }
  },
  "metadata": { "key": "value" }
}
```

The `|` separates alternatives, so you send one value for each `type`. Managed Agents is in beta and needs the `anthropic-beta: managed-agents-2026-04-01` header, which the Python SDK adds for you on `client.beta.environments.*` calls.